**Listing local sessions through the Compliance API fails with the "retention overrides" 503. Is it safe to park my page token and resume in a couple of days?**

It isn't, even though the request will be accepted. The list endpoint for local sessions (those run on users' machines) still takes a page token older than 24 hours, but evaluates it again against the current retention boundary. A parked walk can therefore skip sessions.

For "The local-sessions index cannot currently evaluate retention overrides for this page. Try again later.", choose one of two approaches:

1. Try again later from the beginning, omitting the `page` parameter.
2. Shrink the `created_at` window until the request goes through, and export the range you left out separately on a later run.